"Is the program we're joining a finished release, and which terms govern it?" The product manager of a subtitle-translation service asked this after a developer proposed having Anthropic encrypt the service's data with a key that the company holds.

The developer's plan uses a customer-managed key on Claude Platform, with access obtained through Enterprise Frontier Safeguards (EFS). EFS is in beta. It is available under the company's agreement with Anthropic, for example the Internal use only terms, the Commercial Terms of Service (https://www.anthropic.com/legal/commercial-terms) and the Service Specific Terms (https://www.anthropic.com/legal/service-specific-terms).

So the planning note should record EFS as a beta and cite that agreement. EFS is also just one of the routes to customer-managed keys. Without it, an organization can contact its Anthropic account team or apply for Enterprise Data Controls.